**Worktree isolation in Claude Code: refused git commands**

Worktree isolation applies to a Claude Code session or agent that runs in an isolated git worktree. Claude Code 2.1.325 (November 13, 2026) changed it to refuse these commands in such a session or agent:

- `git bisect run`
- `git maintenance register|start`
- the set-up commands of `scalar`

When one of them is refused, the session or agent is told what still works.